A skeptical systems programmer has heard that a trained model cannot change, and asks how a setting could then make it work harder. Lydia Hallie's July 7, 2026 article on Claude Code explains that the effort level is sent to the model as part of the request, alongside the prompt. The model was trained on how to behave at each effort level, and that learned behavior is baked into its frozen weights, so effort is one more input it responds to. It is considered on every turn and sets how thorough and certain Claude needs to be before it considers the task done. In the article's illustration of one prompt at two effort levels, the high-effort path generates roughly 7x more tokens to reach a higher-confidence answer.